**What exactly is a "tracer provider," and does the Anthropic SDK need a special one?**

No special one is needed. In OpenTelemetry, the tracer provider is the object that creates spans and hands them to your exporter. A span is the record of one operation, such as a request that the Anthropic SDK sends. The SDK picks up whichever tracer provider your application registers, which is why calls like `client.messages.create(...)` in Python keep the same code once tracing is set up.

Order is the one thing to get right. The provider has to be registered before the first SDK call that you want traced, so put the registration ahead of that call in your program.